**Artifacts for comparing and tuning**

Claude Code artifacts, web pages published to claude.ai on Pro, Max, Ultra, Team, and Enterprise plans, support two ways of exploring options. One page can hold several variants to evaluate against each other, such as layouts, copy, API shapes, or implementation plans. A page can also provide sliders, toggles, or input fields bound to whatever you are adjusting, so you explore values directly instead of describing them:

```text
Build an artifact with sliders for the easing curve, duration, and delay so I can try values on this transition. Show the animation live as I move them.
```